**`match.condition` names and empty values by SDK language in Claude Tag**

`match.condition` appears in Claude Tag API responses for a domain entry, a Bundle's allow or block entry. It holds an extra condition on the request, written in Common Expression Language (CEL), and the API can't set it. C# and Go expose it as `Match.Condition`, and Rust as `request_match.condition`. When there is no condition it's `null`, which Python and Rust show as `None`, Ruby as `nil`, Java as `Optional.empty()` and Go as `""`. The API is in beta for Claude Enterprise organizations only.